Thousands of old transit photographs need captions, and the archive's developer has tested exactly one release of her captioning agent: version 2. Bulk jobs should use that release and no improvised helpers.

Bulk jobs suit dynamic workflows in Claude Managed Agents (beta, header `managed-agents-2026-04-01`). A workflow is a program, written by the session's agent, that runs many agents in the background. Two choices restrict it:

```json
{
  "multiagent": {
    "type": "multiagent_20261001",
    "workflows": {
      "type": "enabled",
      "inline_agents": { "type": "disabled" },
      "predefined_agents": [
        { "type": "agent", "id": "agent_01Lm4cV8yQ2tNs7XbKdR5h", "version": 2 }
      ]
    }
  }
}
```

Disabling `inline_agents` stops the workflow from defining unsaved agents of its own, and `"version": 2` pins the one listed agent. The list can't be empty while inline agents are off, or the request returns a 400 error. Direct delegation under `subagents` is a separate setting with inline agents still on by default. Amazon Bedrock does not provide this type.